**When Google Cloud blocks the key grant to Anthropic**

During setup of customer-managed encryption keys (CMEK) for Claude, giving Anthropic's service account access to a Google Cloud KMS key can be blocked by an organization-level restriction. An administrator can clear the way by asking Anthropic for its Cloud Identity customer ID and allowing it. An exception at the project level also works. The restriction in question is domain restricted sharing, enforced through `constraints/iam.allowedPolicyMemberDomains`, and the fix is needed where the Google Cloud organization enforces it.